The copilot-kit-ag-ui finance assistant quickstart in anthropics/claude-quickstarts is set up in five ordered steps. First comes the Node check, where `node --version` must report 22 or newer. Second is a check of credentials. The remaining three are install, provision and run:

```sh
npm install
ant apply --yes agents environments
npm run dev
```

The install is run from the quickstart directory, which is an npm workspace root.